"Turn everything up to the highest setting" was the instruction at a recruiting firm whose pipeline has Claude Opus 4.7 pull job titles, dates and skills from résumés into fixed fields. The bill climbed, and the extracted records barely improved.

That result matches how the `max` level of the effort parameter (`output_config.effort`, which controls token spending) behaves on Claude Opus 4.7. On most workloads, `max` adds significant cost for relatively small quality gains. On some structured-output or less intelligence-sensitive tasks it can even lead to overthinking, and filling fixed fields is structured-output work.

Reserve `max` for frontier problems, and move up to it only when evals show measurable headroom at `xhigh`. For the résumé pipeline, the firm should set a lower level and check the results on its evals. On Claude Opus 4.7, `medium` is the step down for cost-sensitive workloads.